At most two questions are needed to choose among the four Zoom OAuth flows. What is being built settles two cases at once: the Client flow for a chatbot only, and S2S (Server-to-Server) OAuth for backend automation on your own account. Only an app for other users or accounts needs the follow-up about a browser, where a device that has one uses the authorization code flow and a device without one uses the Device Flow. This is the decision tree in the Zoom plugin's `zoom-oauth` skill.